Before a user joins an embedded Zoom meeting, the page can ask for camera and microphone access with `navigator.mediaDevices.getUserMedia({ video: true, audio: true })`. Wrapping that call in try/catch turns the outcome into a boolean: true when the call succeeds and false when permission is denied. The Web SDK Embedding guide in the Zoom plugin for Claude packages this logic as `requestMediaPermissions()`.